# Questions about resuming sessions in the TypeScript Agent SDK

**Why can't I resume a session that I ran earlier?**
Look at `persistSession` in the original `query()` call. The default is `true`. If it was `false`, Claude Code skipped writing the transcript to disk, and the session can't be resumed later.

**Does `persistSession: false` mean that nothing is written?**
No. It skips the transcript, but some session files are still saved to disk.

**Why did a resume from external storage fail after about a minute?**
The `sessionStore` option mirrors transcripts to an external backend so that another host can resume them. During resume materialization, each `sessionStore.load()` call and each `sessionStore.listSubkeys()` call has a timeout, set by the alpha option `loadTimeoutMs`. Its default is `60000` milliseconds. An adapter that doesn't settle within that window makes the query fail rather than hang. The option is ignored when no `sessionStore` is set.

```typescript
import { query } from "@anthropic-ai/claude-agent-sdk";

// store: a SessionStore; savedId: the session ID to resume
for await (const message of query({
  prompt: "Continue the migration",
  options: {
    resume: savedId,
    sessionStore: store,
    loadTimeoutMs: 120000,
    maxBudgetUsd: 3,
  },
})) {
  console.log(message);
}
```

**Does the earlier spend of a resumed session count against `maxBudgetUsd`?**
It does not. The limit covers only what the current call spends, so the `3` above applies to this call and ignores totals restored from the session. The query stops when the client-side cost estimate reaches that many US dollars. Because the estimate can go past the value, leave headroom.